# From Claude's approval page back to Claude: the second half of the flow

Sign-up from a connector nests two requests. Claude asks the connector's authorization server for access to an account, and the server asks `auth.claude.com` who the person is. Signing in with Claude is a Beta Service, and its details can change. This passage picks up once the person has approved the inner request and the browser returns.

The server first establishes identity. It uses its own `state` to locate Claude's request, which it saved earlier, and it checks the `iss` on the callback. Next it exchanges the code and validates the ID token. No account search happens until this is done.

The search has a fixed order: `sub`, the identifier that the OAuth app gives the person, and then email address. An email match doesn't always settle the matter, as the person can need to log in to that account first. When both searches come up empty, the person sees the developer's privacy policy and terms before an account is created. Any sign-up steps follow in the same browser session. They should be brief, because Claude's request lasts 30 minutes.

The permission screen comes next in every case. The `idp_hint=claude` parameter that may have started the flow can be added to a URL by anyone, so the person needs to see who is asking. The screen gives the client's name, the host of its `redirect_uri`, and the email address of the account.

The last step closes the outer request. Provided that Claude's request was saved less than 30 minutes ago, the server redirects to that request's `redirect_uri`, attaching its own authorization code and the `state` that Claude originally sent.